**What does "Not now" do on a drafted message in Cowork?**

*Claude drafted a message for me on a card in my project. I'm not ready for it to go out. If I ignore it and keep chatting, how do I make clear it shouldn't be sent?*

Select **Not now** on the card. In Cowork projects where the organization deploys Claude Desktop with its own model provider and has turned on the project coordinator, that button puts the draft aside.

It also carries an instruction forward. With your next message, Claude is told not to send the draft unless you ask for that. If you later want the message sent, ask Claude to send it.